Detecting that a memory has changed does not require fetching its text. A response that uses `view=basic` returns `content` as `null`, yet the size in UTF-8 bytes and the SHA-256 digest are populated whichever `view` is used. Those two values are `content_size_bytes` and `content_sha256`, read-only attributes of the `anthropic_beta_bedrock_memory` resource in the Anthropic Terraform provider.